**Q: Support for API version 2026-10-21 in the C# Anthropic.Mcp package is just a new feature, right? I usually skip the review for feature-only updates.**

Don't skip this one. Anthropic.Mcp 1.0.0, released on 2026-10-21 as part of the Anthropic C# SDK, did add support for the new API version 2026-10-21, and its changelog listed that under features. The same change, in the same words, was also listed under breaking changes. It counted as both, so 1.0.0 was not a feature-only update.

The API version support was the only feature named for that release. One more breaking change came with it: Anthropic.Mcp began to require the `Anthropic` package at version 13.0.0 or later.